Iccha Sethi, VP of Engineering at Vanta, credited a Vanta engineer with the idea behind the company's tailored, Claude-powered compliance remediation. "An engineer had a breakthrough insight: we already track which cloud provider each customer uses," Sethi said. The team realized it could use that knowledge to automatically generate tailored solution templates or specific AWS CLI commands that customers could immediately apply to resolve compliance violations.